A sheet-music publisher generates long teaching guides from a Ruby app and a PHP app. Both send Claude Sonnet 5 a non-streaming request with `max_tokens` at 50,000. Ruby fails with an exception, while PHP raises nothing about the size, and the team wants consistent error handling.

The Claude SDKs treat an oversized `max_tokens` without streaming differently. Over 21,333, Ruby raises `ArgumentError`, Python raises `ValueError`, TypeScript raises `AnthropicError`, and Go (where the field is `MaxTokens`) and Rust give an error. The C#, Java and PHP SDKs and the CLI never refuse for the models in the Claude models list; they raise nothing, and the request runs until its timeout. The Claude API has no such rule of its own. Streaming removes the Ruby refusal, and the PHP app has to plan for a timeout instead of an early exception.